`block_binding` belongs to preserved thinking on Claude Platform and is sent inside the `thinking` object of a Messages API request. It is a beta field: the request needs the `thinking-binding-controls-2026-08-01` beta in order to use it. Two thinking types list it among their fields, `"adaptive"` (Claude determines whether and how much to think) and `"enabled"` (deprecated extended thinking against a token budget). The types `"disabled"` and `"between_tools"` take no fields besides `type`, so `block_binding` has no place in them.